An online furniture shop rewrites its product descriptions every weekend with Claude Opus 5. Nobody is waiting on the results, yet the developer sends them as ordinary requests and the bill is higher than she would like.

Claude Opus 5 has a base price of $5 per million input tokens and $25 per million output tokens. The Batch API takes 50% off both sides, which brings those rates to $2.50 and $12.50 per million tokens.

Suppose a weekend run uses 10 million input tokens and 2 million output tokens. At base price that is $50 for input plus $50 for output, or $100. Sent through the Batch API, the same work on `claude-opus-5` costs $25 plus $25, or $50. She keeps the model and the prompts and moves the weekend job to batch requests.